**Two marketplace errors in Claude Code that look alike**

*Q: `Failed to load marketplace configuration` and `Marketplace configuration file is corrupted` are the same error with different wording, right?*

They aren't. Both concern `~/.claude/plugins/known_marketplaces.json`, the registry of plugin marketplaces you've added to Claude Code, but the faults differ.

`Failed to load marketplace configuration` means the file is present and either isn't valid JSON or can't be read. An empty file counts, and `claude plugin install` then prints:

```text
✘ Failed to install plugin "my-plugin": Failed to load marketplace configuration: JSON Parse error: Unexpected EOF
```

`Marketplace configuration file is corrupted` means the JSON itself is valid, but what the file holds doesn't fit the registry schema. For that message, look at the entries it names instead of hunting for a syntax mistake.